A federation rule in the example response of the Claude API's List Federation Rules endpoint (`GET /v1/organizations/federation_rules`) has `"type": "federation_rule"` and an `id` that begins with `fdrl_`. Its other fields include `name`, `description`, `issuer_id`, `issuer_name`, `oauth_scope`, `token_lifetime_seconds`, `attributes`, `match` and `target`. An excerpt with placeholder values:

```json
{
  "id": "fdrl_01SDCCSbTxrXDpWc1phhtcfK",
  "type": "federation_rule",
  "name": "prod-deploy-pipeline",
  "description": "description",
  "issuer_id": "issuer_id",
  "issuer_name": "issuer_name",
  "oauth_scope": "oauth_scope",
  "token_lifetime_seconds": 0,
  "attributes": {
    "foo": "string"
  }
}
```